A customer can risk losing intellectual property it already owned when an assignment clause is drafted broadly enough to capture it. Overreach shows up in three other forms as well: licenses wider than the business relationship requires, feedback clauses with no restrictions that hand over perpetual, irrevocable licenses, and work-for-hire language that goes past the deliverables. Anthropic's knowledge-work-plugins repository records these as the common IP issues in the legal plugin's `/review-contract` skill.